**Working with Retool resources from Claude**

For work on resources in a Retool workspace, Claude has four named tools to draw on. Listing is covered by `retool_list_resources` and getting a resource by `retool_get_resource`. On the TypeScript side, `retool_get_resource_typescript_definitions` is the name for definitions and `retool_execute_resource_typescript` is the name for execution. All four belong to the Retool plugin in the Claude marketplace, among the 23 tools that it lists.